A `429` error with a `retry-after` header is how the Claude API answers when you create user profiles faster than the rate limit allows. A user profile is the `uprof_` record for one end customer, and an organization may hold any number of them, so the limit concerns creation and not the total. If you plan to register an existing customer base in bulk, contact your Anthropic account team first, because they can raise the limit for that work.